Suppose a note-taking app wants Apple's on-device model for light tasks and Claude for long documents. The app's own code makes that call, session by session, by handing the model it prefers to the `model:` argument when it creates a `LanguageModelSession`. Passing a `ClaudeLanguageModel` selects Claude. That type comes from Claude for Foundation Models, the beta Swift package that brings Claude into Apple's Foundation Models framework.